The parent organization in Claude Enterprise groups many linked organizations, which can be claude.ai organizations and Claude Console organizations. Shared across the group are identity, SSO, and SCIM. Kept separately by each linked organization are billing, members, projects, and API keys. A typical use is one organization for production and another for staging, and the Compliance API can list the linked organizations with one key.